**Application form for the External Researcher Access Program**

The application form for Anthropic's External Researcher Access Program is located at https://forms.gle/pZYC8f6qYqSKvRWn9. Alignment researchers fill it in with details about their team and their research topic. Submitting it is how a researcher asks for the free API credits that the program provides for AI safety and alignment work that Anthropic considers high priority. A submission does not guarantee approval, since Anthropic may reject applications for any reason.